The optional `subject` field takes the email address of a Google Workspace user in a Claude Tag `gcp_service_account_key` credential. With it, Claude acts as that user; without it, Claude acts as the service account. It works only if the service account has domain-wide delegation, which is granted by a Google Workspace administrator. The field is part of Bundle credentials in the Claude Tag API, which is in beta and limited to Claude Enterprise organizations.